**Does Anthropic have a recorded session on getting more out of Claude Code, something I can watch whenever I have time?**

Yes. Anthropic offers an on-demand webinar titled "Claude Code Best Practices: Power User Insights from Lightspeed Portfolio Companies." It is a technical session that presents Anthropic's best practices for getting the most from Claude Code. Because it is on demand, viewing is not tied to a scheduled live slot. Three speakers are featured: Thariq Shihpar, who works on Claude Code at Anthropic; Adam Mhatre, co-founder and CTO of Photonium; and Matt Moore, founder and CTO of Chainguard.